A job board classifies postings in bulk with Claude. While debugging, the developer inspects what his PHP code sends and notices that the requests have no `custom_id`, although he is sure that he labelled each posting. His array uses `'customId' => 'req-1'`, with a lowercase `d`. That spelling is a pitfall in the Claude API PHP SDK when using the Message Batches API, which submits many message requests as one batch. The key `customId` goes out as written, so the request has no `custom_id`.

He corrects it by using `customID` or `custom_id`:

```php
$batch = $client->messages->batches->create(requests: [
    ['customID' => 'req-1', 'params' => ['model' => 'claude-opus-5-6', 'maxTokens' => 1024, 'messages' => [...]]],
]);
```

The label matters because batch results arrive in any order and are matched to requests on `$entry->customID`.